The numbers don't match. A weekly export at a call-center analytics vendor shows fewer people in the company's Claude organization than the administrator knows are there. The script makes a single list call to the Admin API and writes out whatever comes back.

Pagination, meaning results returned a page at a time, is the first thing to check. For Claude Platform's Admin API it is specified in the Admin API reference at `https://platform.claude.com/docs/en/api/admin.md`, which also specifies endpoint parameters and responses. The developer can look up the endpoint in use, read its parameters and response, and add the paging logic as written there. The reference is available as Markdown:

```bash
curl https://platform.claude.com/docs/en/api/admin.md
```

Authentication and SDK/CLI usage are explained separately, in the Admin API guide at `https://platform.claude.com/docs/en/manage-claude/admin-api.md`.